# How the `←` key became harder to press by accident in Claude Code

Agent view, opened with `claude agents`, is Claude Code's single screen for background sessions, which are full conversations that keep running with no terminal attached. It is in research preview, so its shortcuts may change. Pressing `←` on an empty prompt moves the current conversation to the background and opens that screen, and four changes added checks to the gesture.

Version 2.1.218 introduced the main guard. If `←` came within two seconds of a deletion that emptied the prompt, or of moving through prompt history, Claude Code showed `Press ← again to open agents`. An attached session showed `Press ← again to go back to agents`. The switch happened only on a second press at least a second later, where earlier versions switched at once. The same release stopped a `←` inside pasted or scripted input from triggering the switch.

A Windows-only check also arrived in v2.1.218. A `←` pressed within about half a second of attaching to a background session produced `Ambiguous ←, press again to detach`, and the second press detached.

Version 2.1.219 protected drafts. Typing into the input while Claude Code was waiting to background the session cancelled the switch and displayed `Backgrounding cancelled — you have unsent text in the input. Send it or clear it, then press ← again.`

Version 2.1.221 covered one more way of emptying the prompt. With vim editor mode on, a `←` pressed right after `u` undid the prompt back to empty asked for the same confirmation as a deletion or a history move, and switched on the second press. Before that release, this press switched immediately.